Andre's bootstrap script gets rerun often, and he needs to know how it behaves when a Claude Code plugin install ends up adding nothing. He wants to separate a harmless repeat from a real stop.

`claude plugin install` says why nothing new was installed, and the exit code differs by case:

* The plugin is already installed at that scope. The output looks like `Plugin "formatter@my-marketplace" is already installed (scope: project)`, and the exit code is `0`.
* The person declines a command-source prompt, shown when the marketplace entry runs an install command. The output is `Aborted.` with exit code `1`.
* The person declines a `headersHelper` prompt, or it can't be confirmed without a TTY. The output is `Aborted — the command was not run.` with exit code `1`.

A repeated install therefore passes Andre's success check, while both aborted cases fail it.